The sign-up button on Ingrid's language-course site does nothing when pressed, and the page shows no visible error. As the only developer, she needs to see what the browser sent, what it logged and what happened in the second window that the link opens. After a fix, she wants a check that passes or fails.

The Playwright MCP server, Microsoft's browser automation plugin in the Claude marketplace, provides tools beyond clicking and typing. Network request inspection lets Claude look at the requests a page makes. Console message retrieval brings back the messages in the browser's console. Tab management handles work across more than one tab. The server also supplies test assertion tools, meaning checks that an expected result holds, for end-to-end testing workflows. Ingrid can ask Claude to use the first three to investigate and the assertions to verify her repair.